# Federation issuers and the checks they place on assertions

In the Claude API, a federation issuer is the record of an external OIDC identity provider that an organization has chosen to trust. The trust applies to the RFC 7523 jwt-bearer grant, in which a signed JWT, called an assertion, is presented in an exchange. The record is a `BetaFederationIssuer` object whose `type` is `"federation_issuer"`. Its `issuer_url` has to equal the token's `iss` claim exactly; an example value is `https://token.actions.githubusercontent.com`.

An existing issuer is changed with the beta Update Federation Issuer endpoint, `POST /v1/organizations/federation_issuers/{federation_issuer_id}`. The path parameter names the issuer, and the update is partial. All six body parameters are optional: `check_jti`, `issuer_url`, `jwks`, `jwks_polling_disabled`, `max_jwt_lifetime_seconds` and `name`.

Two of these govern how assertions are judged.

**Lifetime.** `max_jwt_lifetime_seconds` limits the distance between an assertion's `iat` (issued-at) claim and its `exp` (expiry) claim. The allowed range is 1 to 176400 seconds, and the upper bound equals 49 hours. Both claims must be present, and an assertion that lacks `iat` is rejected.

**Replay.** `check_jti` is a boolean that decides whether the jwt-bearer exchange treats a token's `jti` identifier as single-use. The setting reaches only assertions that carry a `jti` claim. A token without one is accepted, and no single-use enforcement is applied to it.

The two settings therefore handle an absent claim in opposite ways. A missing `iat` causes rejection, while a missing `jti` means only that replay protection does not cover that token, even when `check_jti` is `true`.